**Research bot on Claude Sonnet 5.5: web search plus a JSON schema. Does the citations note in the Structured outputs guide describe my setup?**

*I figured 5.5 was recent enough to count.*

It falls just on the other side of the line. The note on citations with web search in Anthropic's Structured outputs guide describes only models later than Claude 5.5. A version number of exactly 5.5 belongs to the earlier group, so Claude Sonnet 5.5 isn't covered. Neither are Claude Mythos Preview, Claude Haiku 5.5, Claude Fable 5.2, or anything else numbered 5.5 or lower.

Don't design your citation handling around that note while you stay on Claude Sonnet 5.5. A request with a schema reaches a later model only when you name that model in `model` or in a `fallbacks` entry.